**Claude Code won't let me disable a plugin and printed some longer command instead. Why?**

Another enabled plugin still needs the one you named. Claude Code plugins can declare other plugins as dependencies, and for plugins from a marketplace, Claude Code takes those relationships into account when you disable something.

If an enabled plugin depends on your target, Claude Code refuses the disable. The longer command it printed is a chained command that disables both plugins in the right order. Run it if you're fine with turning off both. If you still want the plugin that relies on your target, leave things as they are, since the refusal applies while that plugin is enabled and needs it.